# Troubleshooting a Claude Enterprise deployment after launch

**Users don't know where to ask for help.** Set up ongoing support and route by question type. General questions and tips go to a dedicated Slack or Teams channel, access and technical issues go to the IT helpdesk, and developer-specific questions go to a dedicated Claude Code support channel. Add weekly office hours with power users or champions (enthusiastic early adopters), plus monthly user group meetings where people share best practices.

**Nobody is responsible for the deployment.** Designate a program owner. Consider also forming a lightweight Center of Excellence to curate prompts, playbooks and Skills, which are folders of instructions, scripts and resources that Claude loads for specialized tasks.

**New hires have never been shown Claude, or the training is out of date.** Build Claude onboarding into standard new hire orientation. Update training materials quarterly with new features and lessons learned.

**It is unclear what is working.** Run user surveys, champion roundtables and reviews of usage analytics periodically to surface successes and problem areas.

**Requests for new connectors arrive informally.** Keep an allowlist of the connectors and extensions that are approved, and send each new request through the organization's standard IT governance process.

**Sessions last longer, or end sooner, than the organization intends.** Check the Claude Enterprise session security settings, where administrators configure session timeout, re-authentication and session management policies.